Two Claude capabilities, Research and the Google Workspace integration, are the joint subject of one recorded Anthropic session. Its page on claude.com introduces them as the newest things Claude could do at the time of writing and promises attendees guidance on using the tools within their organization. The session is offered on demand under the title "Claude for Work: Unlocking the power of Claude with research and the Google Workspace integration."